How would a team find out that someone registered a certificate authority (CA) on its Claude Enterprise MCP tunnel without permission? An email won't tell them, since Anthropic sends none for CA changes. The team has to look for itself, either in the Compliance API, if the organization has enabled it, or on the tunnel's page in **Organization settings > Tunnels**. Both views travel through Anthropic's content delivery network (CDN) on the way to the organization.